**The session's file list as a check before deletion**

The session's file list in Claude Managed Agents (beta) shows whether a session's output files are there before the session is deleted. It can lag slightly: an output file written at the end of the last turn may take a few seconds after the session goes `idle` to appear. Check that every expected file is listed, download the ones to keep, and delete afterward. Deletion permanently removes the files that the session produced.